**My Claude ticket classification prompt already describes the output format. I assumed sample tickets would be redundant. Are they?**

They still help. Adding a few sample requests with their expected answers, known as few-shot prompting, illustrates how the output should be formatted and improves accuracy and consistency. In a ticket routing prompt for the Claude API, each example pairs a ticket in `<request>` tags with the `<summary>` (one sentence) and `<intent>` (the label) you want back:

```
<request>Hello! I had high-speed fiber internet installed on Saturday and my installer, Kevin, was absolutely fantastic! Where can I send my positive review? Thanks for your help!</request>

<summary>The user seeks information in order to leave positive feedback.</summary>
<intent>Support, Feedback, Complaint</intent>
```